By default, the grow-pipeline skill in Anthropic's small-business plugin renders a run as a visual artifact, which is an HTML page in the house style. Stat tiles show prospects found, drafted and sent. The prospect list appears as rows, each with its reason, and an inferred-contact pill marks a row where one applies. Every drafted message sits in a copy block so the owner can copy it and send it by hand.